A business analyst at an insurance broker maintains a mix of material: a claims flowchart, a few screen mockups, a mind map and a written doc. She asks whether a connection to Claude can revise all of these, or only one kind of drawing. The Whimsical plugin for Claude has separate edit tools for different content types:

```
edit_board
edit_doc
edit_mindmap
edit_sequence_diagram
edit_flowchart
edit_wireframe
```

Her material lines up with those names. The claims chart matches `edit_flowchart`, the mockups (wireframes, in Whimsical's terms) match `edit_wireframe`, the mind map matches `edit_mindmap`, and the written piece matches `edit_doc`. Boards and sequence diagrams have their own tools as well. She connects her Whimsical account and asks Claude for the changes.